**Relative change comes second**

A relative change, such as "33% faster than baseline", compares an eval's side-channel metric (latency, cost or tokens) with a reference run of a Claude-powered app. It belongs after the absolute number, not in place of it. The absolute value is what users feel in production, and the percentage on its own hides whether the latency under discussion is 2 s or 20 s.